**Custom role permissions that stop applying with no audit entry**

A Claude Enterprise member's custom role permissions may seem to stop for no reason, with nothing in the audit log. Check whether the organization provisions through SCIM directory sync with group mappings enabled. In that setup the sync manages roles, not the Members page, and a full sync recalculates any "Custom" role assigned another way back to the mapped role. The fix is to place the member in an identity provider group that is mapped to the "Custom" role under Organization settings > Organization and access, followed by a sync.